The Terraform-style repository of a fashion retailer records the caps intended for each Claude workspace: one for the styling assistant, one for returns chat, one for experiments. An engineer suspects that someone changed a cap by hand and never updated the repository.

An audit through the Rate Limits API settles it. A workspace override is a limit value stored on the workspace itself. The workspace endpoint, exposed in the Python SDK as `client.organization.workspaces.rate_limits`, returns only those overrides by default. Each value carries a `source` field saying where it comes from, and in the default response it is always:

```json
{"type": "workspace"}
```

The audit job reads each workspace's overrides and checks them against what the provisioning automation expects. It must authenticate with Admin API credentials, because keys scoped to a single workspace, including workspace keys, don't work.